Keeping relative paths like `./plugins/my-plugin` in a Claude Code marketplace is possible, provided users receive the plugin directories together with the catalog. A link to `marketplace.json` alone can't deliver them. Put the marketplace in a git repository and tell users to add it by the repository URL instead. Claude Code then treats it as a git source, clones the entire repository, and finds each plugin at its relative path.